Inside a car-wash loyalty app, a private function adds a stamp to a card that the app loaded one line earlier. Claude Opus 4.5 wrapped it in null checks, a fallback card and an error handler. The developer wants that gone but still wants the coupon codes that customers type to be checked.

Overengineering is a tendency of Claude Opus 4.5 and Claude Opus 4.6, and the defensive coding rule in Anthropic's anti-overengineering sample prompt draws the line she needs:

```text
- Defensive coding: Don't add error handling, fallbacks, or validation for scenarios
that can't happen. Trust internal code and framework guarantees. Only validate at system
boundaries (user input, external APIs).
```

A system boundary is where outside data enters: user input and external APIs. The typed coupon code is user input, so validation belongs there. The stamp function is internal code, which the rule tells Claude to trust.